Hannah, an actuarial trainee, types her maths questions in ordinary English. Before she relies on an answer, she wants to understand where the figure comes from when her assistant is connected to the Wolfram MCP Server.

The Wolfram listing in the Claude Marketplace describes the sequence. First, the user submits a query. Next, the LLM (the large language model that is answering) works with Wolfram to convert that query into Wolfram Language for precise evaluation. Finally, the exact results of the evaluation are incorporated into the response that the LLM provides.

By the listing's account, then, Hannah submits her question and the conversion is handled by the LLM working with Wolfram. The reply she reads still comes from the LLM, with the exact evaluated results built into it.